Tenant administrators and organization owners in Claude for Government are responsible for the plugins they distribute to members, so they should read what each plugin contains ahead of the upload, marked or unmarked. Some packages also require an explicit statement of trust before the admin portal adds them. If several such plugins arrive together in one marketplace archive (an archive holding multiple plugins), confirming once is enough for the whole batch. The packages that need this confirmation are the ones marked **Runs code**, a warning that they can run code on members' machines.